Skipping the wait for fast mode capacity requires the first Claude call to fail right away, since the SDK would otherwise pause and retry a `429` on its own. Once the rate limit error is caught, the application resends with `speed: "fast"` removed and accepts a prompt cache miss. On Claude in Microsoft Foundry, where speed comes from the deployment, it switches from something like a `claude-opus-5-5-fast` deployment to a `claude-opus-5-5` one. The setting that makes the first call fail immediately is `max_retries` set to `0`, as the Python SDK spells it.